# Decision Guide: Which Zoom Phone API Endpoint Handles a Number?

Phone number operations in the Zoom Phone API fall under more than one tag. This guide covers the Phone Numbers and Provider Exchange tags as listed in the Zoom plugin of Anthropic's knowledge-work-plugins repository. Operation IDs appear in parentheses.

**If the task is to see numbers,** call `GET /phone/numbers` for the list (`listAccountPhoneNumbers`) or `GET /phone/numbers/{phoneNumberId}` for one number (`getPhoneNumberDetails`).

**If one number needs changing,** send PATCH to `/phone/numbers/{phoneNumberId}` (`updatePhoneNumberDetails`).

**If the numbers to add are BYOC numbers,** use their dedicated path, `POST /phone/byoc_numbers` (`addBYOCNumber`).

**If a user should get or give up a number,** work under the user's path. `POST /phone/users/{userId}/phone_numbers` assigns a number (`assignPhoneNumber`), and `DELETE /phone/users/{userId}/phone_numbers/{phoneNumberId}` unassigns it (`UnassignPhoneNumber`).

**If the numbers are unassigned,** two operations apply. `PATCH /phone/numbers/sites/{siteId}` updates a site's unassigned numbers (`updateSiteForUnassignedPhoneNumbers`), and `DELETE /phone/numbers` deletes unassigned numbers (`deleteUnassignedPhoneNumbers`). Unassigning and deleting are separate operations: both use DELETE, but one acts under `/phone/users/{userId}` and the other on `/phone/numbers`.

**If the numbers are peering numbers,** switch to the Provider Exchange tag, where the path `/phone/peering/numbers` takes four methods:

- GET lists them (`listPeeringPhoneNumbers`).
- POST adds them (`addPeeringPhoneNumbers`).
- PATCH updates them (`updatePeeringPhoneNumbers`).
- DELETE removes them (`deletePeeringPhoneNumbers`).

**If they are carrier peering numbers,** the list comes from a different path in the same tag, `GET /phone/carrier_peering/numbers` (`listCarrierPeeringPhoneNumbers`).